A robotics lab pins one version of its terminal coding assistant on all shared machines, currently v2.1.300, and reaches Claude through Microsoft Foundry. A researcher finds that the automatic mode her collaborators use isn't available to her with Sonnet 4.6.

Claude Code auto mode is available on every provider, but three of them set minimum versions. On Amazon Bedrock, Google Cloud (Google managed), and Microsoft Foundry, auto mode with Opus 4.6 or Sonnet 4.6 requires Claude Code v2.1.328 or later. With Haiku 5.5 on those same providers, it requires v2.1.293 or later. The lab's v2.1.300 meets the Haiku 5.5 minimum and falls short for Sonnet 4.6, so the fix is to update Claude Code to v2.1.328 or later. These version notes don't apply to a Claude subscription, the Anthropic Console, Claude Platform on AWS, or Google Cloud (Anthropic managed).